# Which CA fingerprint command fits your MCP tunnel install?

Each install of the tunnel stack for an MCP tunnel in Claude Enterprise uses a certificate authority (CA), and the way to get that CA's fingerprint depends on three questions. Answer them in this order.

**1. Is the release older than 3.0.0?** If it is, skip the commands below. Request the fingerprint from your Anthropic account team, and leave every certificate unrevoked until you have it.

**2. Does the install use your own server certificate?** In that case the deployment type doesn't matter. Change to the directory that contains `ca.crt`, confirm that the file belongs to the CA that signed the `tls.crt` deployed on this install, and run:

```bash
openssl x509 -in ca.crt -noout -fingerprint -sha256 | cut -d= -f2 | tr -d : | tr A-F a-f
```

**3. How was the stack deployed?** This question applies only on release 3.0.0 or later, without your own server certificate.

*Helm, Argo CD, or `kubectl apply` (Kustomize included):* all of these use the Helm command, which reads `ca.crt` out of the `mcp-tunnel` secret in the `mcp-tunnel` namespace. If the install has a different install name, substitute it for `mcp-tunnel`.

```bash
kubectl -n mcp-tunnel get secret mcp-tunnel -o jsonpath='{.data.ca\.crt}' | base64 -d |
  openssl x509 -noout -fingerprint -sha256 | cut -d= -f2 | tr -d : | tr A-F a-f
```

*Docker Compose:* work from the deployment directory. If you added hosts, use the first host.

```bash
sudo cat data/ca.crt | openssl x509 -noout -fingerprint -sha256 | cut -d= -f2 | tr -d : | tr A-F a-f
```